**Before I add a long design prompt to my setup, has anyone compared Claude's output with and without it?**

The Claude Cookbook guide "Prompting for frontend aesthetics," published October 21, 2025, with example code that calls `claude-sonnet-5-5`, showed paired results for three requests:

- "Create a SaaS landing page for a project management tool"
- "Build a blog post layout with author bio, reading time, and related articles"
- "Create an admin panel with a data table showing users, their roles, and action buttons"

Each was generated once without and once with the aesthetics prompt, a block of design instructions on typography, color, motion and backgrounds. Without guidance, Claude often defaulted to simplistic designs with white and purple backgrounds. With the prompt, the designs were more varied and visually interesting.